Web search paired with code execution is the Claude Platform combination for questions that need up-to-date information and nontrivial computation over it. A request such as "compare this quarter's earnings across the top five cloud providers" fits well. Claude first searches for data, then writes Python that processes, tabulates or visualizes it. If the first pass surfaces a gap, an optional further search can follow.